**How to Prepare for the RainFocus Connector in Claude**

The RainFocus connector links Claude to the data of events run on RainFocus, an event marketing and management platform. Its listing in the Claude marketplace sets two prerequisites and leaves write access to an administrator. The steps below follow those conditions.

**Step 1: Confirm the account.** The connector requires a RainFocus account, and that account must have Integration Suite access.

**Step 2: Have an MCP Profile configured.** A configured MCP Profile is the second requirement. MCP Profiles is the OAuth-secured AI agent connectivity layer within RainFocus Nexus, and it is the route by which Claude gets access to event data. The configuration is done through the Integration Suite.

**Step 3: Review the listed tools.** The listing shows 21 tools whose names begin with `get_` and three whose names begin with `post_`. The three `post_` tools are:

```
post_room_store
post_sessionTime_store
post_session_store
```

**Step 4: Decide which write actions the use case needs.** Write actions are enabled individually by the organization's RainFocus admin, one tool at a time. The purpose stated in the listing is that Claude gets only the write access a given use case actually needs. A team should name the specific write actions it wants and ask the admin for those.

**Step 5: Add the connector.** The RainFocus page in the marketplace on claude.com carries an "Add to Claude" link, which opens in a new tab.